The effort setting in Claude Chat and Cowork can be tuned with a simple trial on work done regularly. Run a task at default effort and record three things: how long it took, how complete the answer was and how much revision it needed. Then run the same task again one effort level lower. Compare the results across three different types of task.